A desktop support lead gave the engineering team only the coding side of the app by switching off quick questions and drafting in a device profile. He wants to know whether that setup will last.

It relies on `chatTabEnabled` ("Allow Chat", a boolean since 1.13576.0) in Claude Desktop on 3P (third-party deployments). That key is deprecated in favor of `desktopHome` and is accepted until December 17, 2026. If it is still present afterward, releases that follow 4.4212 and its hot fixes will ignore it, while earlier releases go on reading it.

On the releases that ignore it, people who had only Code will also get the Claude tab, unless `desktopHome` is set to `off`. A device profile containing nothing but settings past their deprecation date will have no effect, as though it were not installed. To keep the team on Code alone, he should set `desktopHome` to `off`.